**What is Anthropic's Development Partner Program, and can any company sign up?**

It's an optional program through which eligible organizations voluntarily share their Claude Code sessions with Anthropic. Anthropic uses those sessions to improve its services, and that includes training its models. Taking part is the organization's choice, and the program is meant as a transparent way to help shape Claude while keeping control over your data.

Not every company qualifies. Accounts on Anthropic's zero data retention agreement are not eligible for the Development Partner Program. If your organization has that agreement in place, it can't take part.